**Finding out which call auto mode denied, and why**

A script that logs auto mode denials in Claude Code needs the tool, its arguments, the call's identifier, and the cause. These arrive in the hook's JSON input as `tool_name`, `tool_input`, `tool_use_id`, and `reason`, next to the fields common to all hooks. Calls to MCP tools add an `mcp_server` object. Command hooks read this JSON from stdin, and HTTP hooks get it as the POST request body. The event that delivers this payload is `PermissionDenied`.